**Where Claude Desktop and computer use setting changes are recorded**

When an organization changes a Claude Desktop setting, such as "Allow workspace folders", or a computer use setting, such as its list of allowed apps, the change can be found through Anthropic's Compliance API. Call `GET /v1/compliance/activities` and look inside the `updates` array of an activity. The matching entry identifies the setting by `type` and shows the before and after states as `previous_value` and `current_value`. The activity object that holds this array is named `ClaudeOrganizationSettingsUpdated`.